`thinking` and `redacted_thinking` are content block types that a Claude API assistant turn can contain. With tool use, every one of these blocks has to be passed back exactly as received, and that includes blocks whose `thinking` field is empty. If the application filters content blocks by type before resending, the filter must let both types through.